**`zoom_sdk_raw_data_def.h`**

`zoom_sdk_raw_data_def.h` is a header of the Zoom Meeting SDK for Windows that the Zoom plugin's zoom-meeting-sdk-windows skill marks as required for `YUVRawDataI420`, the type in which raw video frames are delivered. In the skill's raw video example it appears together with two headers from the `rawdata` directory, `zoom_rawdata_api.h` and `rawdata_renderer_interface.h`, after `<windows.h>` and `<cstdint>`.

```cpp
#include <windows.h>
#include <cstdint>
#include <rawdata/zoom_rawdata_api.h>
#include <rawdata/rawdata_renderer_interface.h>
#include <zoom_sdk_raw_data_def.h>  // REQUIRED for YUVRawDataI420
```